**Plugin skill names in Claude Code**

A plugin skill is a skill that ships inside a Claude Code plugin, and its name always carries the plugin's name as a prefix. The example plugin `my-first-plugin` contains one skill, `hello`. To run it, start a Claude Code session with the plugin installed and enter:

```
/my-first-plugin:hello
```

Claude responds with a greeting. The prefix is not special to this example; every plugin skill's name has one.